Marcus, a freelance developer, wants his cosmetics shop assistant to greet shoppers by name and mention how many items are in their basket, so he pastes both into the system prompt. Cache reads drop. The commerce-prompt-caching skill in Anthropic's commerce-builder plugin explains why: anything per request in the static system block or the tool list, such as a name, a cart count, a page, a clock or a request id, breaks the hit. The first four belong in the context message. In the `anthropics/commerce-agents` reference agents, `build_dynamic_context(...)` renders that text once per turn, `context_message(...)` wraps it as a system-role message, and the loop appends it after the user's message. (On a model before 5.5 it is a second system block instead.) A request id belongs nowhere in the prompt, so Marcus removes it entirely.